A forced tool call is one that the request demands through `tool_choice` instead of leaving the decision to the model. On Claude API models where adaptive thinking (`thinking: {"type": "adaptive"}`) accepts forcing, which is not all of them, the forced call skips thinking for that response. The `content` array opens with the tool call and includes no `thinking` block. Parsing code should therefore select blocks by `type` and not rely on a thinking block being present.